# Questions and Answers on the marketing-claims-review Skill

These answers cover the marketing-claims-review skill in the product-legal plugin of Anthropic's claude-for-legal GitHub repository.

**Does a claim's category decide whether it is a legal problem?**
No. The five categories (vague/subjective, specific factual, comparative, implied and absolute) are structural patterns. Actionability depends on the currently operative rule in the jurisdiction, the available substantiation and the audience, all of which must be researched first.

**What order does a review follow?**
The skill sets four steps: extract every assertion of fact, comparison or promise while ignoring pure puffery, classify and check each claim, check the copy against the product, and produce the output.

**Why compare the copy with the product?**
Copy is commonly written from an early spec, and nobody updates it when the product changes. The skill says to check the PRD (product requirements document) or ask the product manager.

**Can a company ban competitor comparisons?**
Yes, through the comparative claims policy in `~/.claude/plugins/config/claude-for-legal/product-legal/CLAUDE.md`. Under "never", the skill has Claude flag every comparative claim. Under "allowed with substantiation", Claude looks for the substantiation.

**Is "Enterprise-grade security" just puffery?**
The skill treats it as a specific factual claim that should be spelled out, for example as SOC 2, or else it stands as a promise. "HIPAA compliant" is likewise factual, a contractual promise that needs an available BAA (business associate agreement) and a product configured for it.

**Can a non-lawyer get copy approved?**
When the configured role is Non-lawyer, "Ready to ship: Yes" requires an explicit yes that an attorney reviewed it, because approving a claim for publication is a legal act. If no attorney has, Claude is told to prepare a one-page brief for one. "With changes below" and "No — rewrite needed" are review calls and are not gated.